A GOTCHA entry is one of the three formats in `lessons.md`, the incident log of Anthropic's On-Call Kit. It occupies a single line and is used for a tool or environment surprise that is not an incident. The line holds a date in parentheses, followed by the surprise and the rule that the surprise implies:

```
- GOTCHA ({{date}}): {{the surprise, and the rule it implies — one line}}
```